**High-resolution image reading in Claude Opus 5.5**

Claude Opus 5.5 reads images at high resolution, up to 2,576 pixels on the long edge. At that resolution, small details come through clearly, including a hex color value, the version of a logo, or a line of legal text. These are the details that decide whether an asset matches a rule when images are checked against a document such as brand guidelines.